The output contract of the `k12-lesson-plan-creation` skill is the file `references/output.md` in the GitHub repository anthropics/k12-teacher-skills, and it sets hard requirements for the content of lesson documents. One rule says that student-facing text reads at the students' reading level, which the teacher may state separately from the grade. The contract's own example is "my 6th graders read at a 2nd–4th grade level". That request means grade-6 content carried in sentences a 2nd–4th grade reader can read: short sentences, everyday words and one instruction at a time.